**Q: Did Anthropic recently add a way to get Claude ready for a Slack channel ahead of time? When was that?**

Yes. An entry in Anthropic's Claude changelog dated Oct 20, 2026 announced it under the title "Set up Claude for a public Slack channel before it joins." The feature was released as a beta. It lets an admin configure Claude for a public Slack channel at a point when Claude is not yet a member of that channel, and the work is done in the admin settings of Claude Tag. The announcement covers public channels specifically.